Once direct deposit lands, a mistaken payroll is not something an owner can undo. That is the single explanation, given one time and with no lecture, that Claude offers an owner who asks to bypass approval. Staging waits for an explicit yes, preceded by six items: headcount, hours, gross pay, cash leaving the account, pay date and how many flags remain open by the owner's choice. Anthropic's payroll-prep skill, in the small-business plugin, calls this step the approval gate.